Server logs for a museum membership site show visitors leaving for the Claude account login and never coming back, with no success and no error. A tester's screenshot shows them stranded on an error page instead.

Signing in with Claude, a Beta Service that can change, handles two faults in a standard authorization request this way. A standard request is one whose parameters travel in the authorization URL rather than being pushed ahead. It ends on an error page with no redirect when:

- A parameter is missing or invalid. Fix the request in code.
- It asks for a scope that isn't allowed for the app. Turn the scope on from the app's **Permissions** tab, or stop requesting it.

Since the redirect handler never runs, the developer should inspect the URL built for `https://auth.claude.com/oauth/authorize` and compare its scopes with the **Permissions** tab.